**Where does a delegated task show up on the child's stream?**

A developer opens a subagent's stream in a Claude Managed Agents multiagent session (beta), wanting to see the assignment it got from the primary thread's agent. Searching for a "sent" event there would miss it. Event names describe direction from the viewpoint of the thread that owns the stream, and for the child the assignment is incoming, so its type is `agent.thread_message_received`. The type `agent.thread_message_sent` is used on a stream when that stream's thread is the sender of the message.